**Glossary: Terms for Designing a Compliance API Integration**

**Activity Feed.** The stream of `Activity` objects that Claude Platform's Compliance API exposes. A single page of results holds as many as 5,000 activities, since 5,000 is the highest accepted `limit`.

**Consumption pattern.** The method a client uses to read the feed. Two exist, window polling and cursor-driven incremental reads. The `Activity` objects they return are identical, and the same constraints govern both. What separates them is the state the client carries from one call to the next.

**Window polling.** A periodic query for a span of time, with `created_at.gte` as the lower bound and `created_at.lt` as the upper bound. Pick it for a pipeline that runs on a fixed schedule, prefers stateless workers, and can tolerate windows that replay or overlap.

**Cursor.** A value taken from one response and sent on the following request. It is an opaque string, and clients must not parse it.

**Cursor-driven incremental reads.** The pattern built on persisting that cursor. It is the better match when the delay between an activity occurring and the pipeline ingesting it should be as low as possible, when already drained pages should not be read twice, and when durable storage is available to hold the cursor between runs.

**SIEM.** Security information and event management, the system whose existing events the Compliance API output is correlated with.

**Design choices.** The three decisions a production integration makes: the consumption pattern, the way its output correlates with the SIEM, and the place where long-term copies of activity and content live. All three are independent of the endpoints themselves.